**When can clients reconnect after a restore?**

*Our restore of self-hosted Claude Managed Agents finished without errors, and the server and sandboxes have started. Can I just switch our client apps back on?*

Run one test before you do. Start a session on the restored deployment and ask the agent to run a command. The result decides what happens to your clients.

If the command runs, start your clients again. If it doesn't, leave them stopped and troubleshoot the deployment until that check passes. The same test applies whether you deploy on Kubernetes or Docker Compose, and it comes after the sandboxes are started, as the first step of returning the deployment to service.